Tax season multiplies the support volume at an online tax-filing product, and its platform team wants Claude-based ticket sorting that scales on the web. At present the team's services are reachable only from inside the company network.

The team is comparing two integration styles. With the push-based approach, the ticketing system sends a webhook event to the routing service, which classifies the ticket with Claude and routes it. With the pull-based approach, the team's code fetches tickets on a schedule.

Push is the more web-scalable of the two, which matches the team's goal. It comes with a requirement: the team has to expose a public endpoint for the ticketing system to call, so an internal-only service is not enough. If the team decides against opening such an endpoint, pull remains available and is easier to implement, though it is the less web-scalable option.